Most of what an accounts-payable agent on the Claude API does is routine lookup, but now and then it sends a payment that cannot be recalled. The developer reports one average over all eval cases, and a single wrong payment barely moves it.

Aggregation, the way per-case scores combine into a headline number, should match the question being asked. A mean is the right tool for typical-case quality, such as how well the agent handles ordinary lookups. It is the wrong tool for rare, high-stakes behaviours such as data deletion or irreversible actions, because the many easy cases dilute the few that matter.

For the payment behaviour, use fail-on-any, where a single bad case fails the metric, or report the worst case. The mean can remain for everyday quality, with the stricter aggregation covering irreversible actions.